**Question:** I'm writing a Claude Code skill, and its SKILL.md has to mention files in the skill's own folder. I've been hardcoding the path from my laptop. Surely there's a better way?

**Answer:** Use the `${CLAUDE_SKILL_DIR}` variable. Claude Code 2.1.69, released March 5, 2026, added it so that a skill can reference its own directory from within its SKILL.md content. Write the variable where you had the hardcoded folder path. For example, if your skill folder holds a file that you named `checklist.md`, the SKILL.md could say:

```
Follow the steps in ${CLAUDE_SKILL_DIR}/checklist.md.
```

Versions before 2.1.69 don't have this variable.